A pet-sitting marketplace lets owners cancel a helper agent that is waiting for their yes or no on a sitter. The developer planned to display the helper's parting words afterwards, but no such message ever comes.

None is generated. In a Claude Managed Agents (beta) multiagent session, that helper is a child thread blocked on `requires_action`, the state of waiting on a pending tool call. When a `user.interrupt` hits it, the model is not sampled. The server closes each pending call with an error tool result and goes straight to re-emitting `session.thread_status_idle` with `stop_reason: end_turn`.

The app should watch for that status event as the sign that the cancellation went through, and show wording of its own, such as "Request cancelled." A thread belonging to a workflow run (dynamic workflows) isn't covered by this description, because it has separate interrupt rules.